A designer who builds skills in her spare time lists the files in her plugin folder and finds a `.DS_Store` and a `__MACOSX` entry that she never created. She assumes they're harmless and is about to commit everything.

For a plugin headed to Anthropic's directory, those entries cause a block. Directory validation blocks any plugin that contains `.DS_Store`, `Thumbs.db`, `desktop.ini`, or `__MACOSX`. Before committing and pushing to GitHub, she removes these system files from the plugin folder and adds all four names to `.gitignore`:

```text
.DS_Store
Thumbs.db
desktop.ini
__MACOSX
```

Both steps are part of the cleanup: she deletes the entries that exist now, and she lists the names in `.gitignore`. After that she commits the plugin files and pushes them to her repository on github.com.